`anthropic_beta_deployment` is a data source in the Anthropic Terraform provider, which is published as `anthropics/anthropic` and is in public beta. It reads a Claude Managed Agents deployment. A deployment is a configured instance of an agent: it binds the agent to everything needed to run it autonomously, namely an environment, credentials, initial events and an optional schedule.

```hcl
data "anthropic_beta_deployment" "example" {
  deployment_id = var.deployment_id
}
```